Claude Opus 4.7 and Claude Opus 5.6 both use adaptive thinking, in which the model decides how much to think and the effort parameter steers it. They differ on two points. Claude Opus 5.6 has adaptive thinking always on, whereas Claude Opus 4.7 has adaptive thinking without the always-on designation. The effort default on the Claude API is `high` for Claude Opus 4.7 and `medium` for Claude Opus 5.6.